vidIQ is a listing in the Claude marketplace that carries the tagline "Research and create for YouTube, Instagram & TikTok." According to the listing, vidIQ gives Claude access to creator intelligence and content workflows across three platforms: YouTube, Instagram and TikTok. Both halves of the tagline show up in its description, which covers research tasks such as studying YouTube keywords and trends as well as creation tasks such as generating titles and scripts.